# How to give a skill to everyone in a Claude organization

An organization owner on a Claude Team or Enterprise plan can distribute approved skills (packaged workflows and capabilities) to all members from one place. Organization-wide skill management is offered on those two plans.

## Check two switches first

Open **Organization settings > Plugins & skills** and select the "Policy" tab. Both **Cloud code execution and file creation** and **Skills** must be toggled on. Skills depend on code execution, so they are unavailable while code execution is disabled.

## Add the skill

1. Go to **Organization settings > Plugins & skills**.
2. Click "Add" in the upper right corner.
3. Pick "Upload a skill" or "Create a skill."
4. For an upload, select a .zip file that holds the skill. The archive must include a SKILL.md file.
5. For a new skill, type its name and description in the modal and click "Create."

Provisioning takes effect immediately for all users in the organization.

## What members see afterward

The skill shows up for everyone under **Customize > Skills**, which means that individual members no longer have to upload their own copy of it. It arrives already enabled. A member who doesn't want a particular owner-provisioned skill can toggle that one skill off, so the organization gets consistent, approved workflows while each person keeps some control over their own setup.